**Authorization endpoint** and **Issuer** are two `https://` fields of **Tunnel OAuth configuration**, the Claude Enterprise setting that holds OAuth URLs on an MCP tunnel connector. **Authorization endpoint** is the sign-in URL, public or on your corporate network, with the host and port that members' browsers use. It can't be under `tunnel.anthropic.com`. **Issuer** is the identifier in the server's metadata and tokens. It may be internal, such as `https://sso.example.corp:8443`, because Claude validates with it and doesn't connect to it.